Kenji, a startup founder who pays the cloud bills, imagines a bad deploy producing forty new errors in ten minutes, each one launching a paid agent run. He wants to know what limits the spending.

Two settings in the Sentry autofix quickstart (anthropics/claude-quickstarts, `managed-agents/sentry-autofix`) apply. `AUTOFIX_MAX_USD` is a hard spend cap on each Claude Managed Agents session, with a default of $10 at list prices. A session that reaches the cap pauses.

A per-session cap alone would grow with the number of sessions, since the host creates one session per issue. `AUTOFIX_MAX_ACTIVE` therefore limits how many fixes run at once, and its default is 3. When a burst of new issues exceeds that limit, the extra issues are logged and skipped instead of multiplying the cap.